A backlog of scanner findings can be reduced by first comparing it with the code itself, then gathering repeats under their shared root cause. The threat model is used to rank what matters, and owners are assigned. Attendees practice this sequence in the exercise that Anthropic calls "Burn down a backlog," part of its "Claude for Security Leaders, Level 2" workshop.